**One sender parser for several platforms**

A tool that processes Safety Case messages from more than one platform meets different sender shapes in the beta Safety Cases API. Messages on Claude Platform on AWS and on Claude Models on Google Cloud (Anthropic managed) come with a `federated_actor`. Those on Claude Platform come with an `api_actor`, a `service_account_actor` or a `user_actor`. Expect a single sender at most, plan for `null` when Anthropic recorded none, and accept unfamiliar types. The field to parse is `actor`.